**Q: My impression is that Claude's diligence skill only flags lawsuits that have already been filed, and skips HR issues. True?**

Both parts are mistaken. The diligence-issue-extraction skill, in the corporate-legal plugin of Anthropic's claude-for-legal repository, has a litigation check list that goes beyond filed cases. It covers pending matters and reserves, threatened claims, regulatory inquiries, and pattern litigation such as consumer class actions.

Employment documents have their own list of four checks. Claude is directed to look for change-of-control severance triggers (the parachute cost), key employee retention risk, pending employment litigation, and classification risk, which the skill describes as "contractors who look like employees."